Recruiters at a staffing agency mark single Claude conversations with the code of the vacancy they're filling. The developer has been copying those codes into a side table, because the spending report should reflect them too.

The usage and cost analytics API (beta, header `analytics-usage-cost-2026-08-24`) can include chat and session tags directly. Write `claude_apps` where a project tag request has `claude_project`. The first line groups, and the second filters:

```
group_by[]=tags.claude_apps[cost_code]
tags[claude_apps][cost_code][]=CC-4410
```

Project tag rules carry over. A filter's keys and values are part of the URL and can appear in request logs; grouping keeps the value out, though the key still appears. Values are case-sensitive and keys aren't. A request can filter by up to 20 tag values in total. A parent organization's key gets a `400` error for these tags.